**What order do I do things in to use my own KMS key with Enterprise Frontier Safeguards on Claude Platform on AWS?**

*I planned to write the key and its policy first, then make the workspace.*

Reverse that order. The sample key policy in Anthropic's customer-managed key guide needs the workspace's compartment ID, so the workspace has to be created before the key. For Enterprise Frontier Safeguards (EFS, in beta), the sequence is:

1. Create the workspace.
2. Create a customer-managed key in AWS KMS, in the same region as that workspace.
3. Register the key with Anthropic under **Encryption keys** in the Claude Console. You reach it from the Data retention page with **Organization** selected at the top.

The key is optional: a workspace that has none uses an Anthropic-managed key.